Sometimes a request to Claude fits several places equally well and it is unclear which to use. Claude Tag has a tie-breaker for this: go with the public channel. The reason is that more people benefit there, since colleagues can read the answer and the corrections Claude saves improve its later replies for everyone in the channel.